**Q: In the claude-cookbooks hiring report, runway is just cash divided by gross burn, correct?**

Not quite: it divides by net burn. The sample report `hiring_decision.md` in the chief of staff agent folder of anthropics/claude-cookbooks takes net burn as monthly gross burn minus monthly revenue, and runway as cash in bank divided by monthly net burn. With the fictional TechStart Inc figures, $525,000 minus $290,000 gives a net burn of $235,000, and $10,000,000 divided by that gives 42.6 months. For the post-hiring figure, the report first subtracts the $129,000 of one-time hiring costs, leaving $9,871,000, and then divides by the new net burn of $300,000 a month to get 32.9 months.